"Vocabulary & anticipated challenges" is the third part of an English language arts plan produced by Anthropic's `k12-lesson-plan-creation` skill. It presents 2–3 Tier 2 target words, each with a definition and its context in the text. It also lists 3 misconceptions specific to this text and task, drawn from the Learning Commons Knowledge Graph or from training knowledge. Every misconception follows the same format: *What students do* / *Why it happens* / *Teacher move*.